The MCPJam connector for Claude, listed in the Claude marketplace for testing MCP (Model Context Protocol) servers, includes tools for projects, servers and clients:

```
create_project
create_project_server
connect_project_server
cancel_project_server_connection
call_server_tool
check_host_compatibility
create_client
```

Three of these seven names contain `project_server`. The connector accesses hosted MCPJam project resources and does not launch local stdio servers on the user's computer.